Accepting a folder's trust dialog became a precondition in Claude Code 2.1.238, even under `claude -p`, for two things: inline MCP servers in project or `--add-dir` agent files, and header helpers in a project `.mcp.json`. That version also withheld inherited credential environment variables from helpers that come from a plugin, an agent file or a project `.mcp.json`, and made the Claude config directory the place where user, managed and claude.ai-scope helpers run. The helper in question is MCP `headersHelper`.